Identity, eDiscovery, data security and AI security posture management are four of the tool categories in which an enterprise can find an integration with Claude. The others are data loss prevention (DLP), secure access service edge (SASE), security information and event management (SIEM) and security operations, and AI observability and telemetry infrastructure. Anthropic says over 100 security and compliance providers cover these categories with Claude Compliance API integrations.